A product designer caught herself writing long, careful briefs whenever she asked Claude to build a small interactive prototype, yet typing loosely when she only wanted advice. Was that peculiar to her?

Anthropic's AI Fluency Index (February 2026) suggests it is not. In its sample of Claude.ai conversations, 12.3% involved artifacts, meaning code, documents, interactive tools and other outputs. Users in those conversations were more directive than in non-artifact ones. They were more likely to clarify their goal (+14.7 percentage points), specify a format (+14.5), provide examples (+13.4) and iterate (+9.7). Anthropic summarizes this as doing more to direct the AI at the outset of the work. The designer's careful briefs match that pattern. The same report adds a caution: the extra direction did not come with more evaluation, which was lower in artifact conversations.